**The `ai-readiness` command in Anthropic's private-equity plugin**

Anthropic's GitHub repository anthropics/financial-services bundles skills, slash commands and data connectors into vertical plugins, which are packages organized by financial-services vertical. The private-equity plugin includes a slash command called `ai-readiness`, defined in `plugins/vertical-plugins/private-equity/commands/ai-readiness.md`. The file opens with front matter, a short block of metadata that states the command's purpose and the input it expects:

```
---
description: Scan the portfolio for the highest-leverage AI opportunities
argument-hint: "[path to quarterly materials folder, or company names]"
---
```

Beneath that block, the command directs Claude to load a skill of the same name, `ai-readiness`, and to scan portfolio companies for AI leverage. The scan has three parts. The first is a go / no-go gate, a proceed-or-stop call applied to each company separately. The second is a set of quick wins ranked by their impact on EBITDA (earnings before interest, taxes, depreciation and amortization), with the ranking drawn across the whole portfolio. The third is what the command calls replays, "that hit multiple companies at once."

As the argument hint shows, the input can take either of two forms: a path to a folder of quarterly materials, or a list of company names. Claude is instructed to use whichever one the user supplies. When the command arrives with neither, the instruction is to ask which companies belong in the scan and to request the latest quarterly materials for them.

The repository's README states that nothing in it constitutes investment, legal, tax or accounting advice, that every output is staged for human sign-off, and that users are responsible for verifying outputs.